Which parts of a stored sign-in can a developer edit in the `ant` CLI for the Claude API? A profile's workspace (`workspace_id`), organization (`organization_id`), base URL (`base_url`), scope (`scope`), client ID (`client_id`) and Console URL (`console_url`) make up the full set of writable keys. The subcommand that writes them is `ant profile set`. After a workspace change, sign in again under that profile, because the existing token stays scoped to its original workspace.

```bash
ant profile set base_url https://api.anthropic.com --profile work
```